List Workspaces For Service Account is the read operation among the Claude API's beta service account Workspaces endpoints. It uses the `GET` method, and `{service_account_id}` identifies the service account whose workspaces are listed:

```
GET /v1/organizations/service_accounts/{service_account_id}/workspaces
```

Authentication is restricted: the endpoint requires an OAuth access token scoped to `org:admin` and does not accept Admin API keys.